What ends up after `Bearer` matters when the `ant` CLI feeds a raw request to the Claude API. If the `Authorization` header receives a complete JSON document of credentials, the call returns nothing at all or fails with an HTTP/2 protocol error. This happens when `ant auth print-credentials` is run with no flags, since the full JSON is what that form prints. The flag that yields the bare token, and the one to use for every header, is `--access-token`.